**System prompt instructions don't guarantee a response's opening**

A system prompt instruction, sent in the Messages API `system` field, can ask Claude for a format or a direct answer, but it doesn't guarantee how the response starts. That sets it apart from a prefill, an `assistant` message placed last in `messages`, which Claude 4.5 and earlier models continue from the exact text you wrote. When you use a system prompt in place of a prefill, check the response's text in your code.